**Confirming that a token exists and is sent properly**

To learn whether a Claude Code plugin's token is present in the environment, print it with `echo $API_TOKEN`. An empty result means the variable must be set:

```bash
export API_TOKEN="your-token"
```

A token that exists can still be sent badly. The Authorization value needs the word `Bearer` and a space in front, so `"Bearer sk-abc123"` is correct while a bare `"sk-abc123"` is wrong. The plugin-dev authentication reference for MCP (Model Context Protocol) servers files these two problems as "Token not found" and "Token in wrong format".